**My understanding is that the Zoom Video SDK token for a macOS app is created by the server and doesn't last long. Do I have that right?**

You do. The macOS Video SDK reference in the partner-built Zoom plugin for Claude (GitHub repository anthropics/knowledge-work-plugins) lists `VIDEO_SDK_TOKEN` under runtime-only values and says it "is server-generated and short-lived." Two required environment variables relate to it. `ZOOM_VIDEO_SDK_SECRET`, which is server only, is used for JWT signing of the Video SDK token. `VIDEO_SDK_TOKEN_ENDPOINT` holds the URL from which the desktop app fetches the token, and that URL comes from your backend deployment config.